When a person must review an action before a Claude Managed Agents agent takes it, the tool should stay on `always_ask`. Letting the server decide is not a substitute, since it may run or deny a call on its own evaluation and only sometimes pauses for approval. That server-evaluated option is the `auto` policy, which Anthropic's launch-your-agent reference says is not a human checkpoint. Together with `always_allow`, these make up the three permission policy types for tools.